# Incident Review (Illustrative): A PHP Tutoring App After a Claude Model Change

This fictional review follows a tutoring app written with the PHP SDK for the Claude API. The team moved it to a model that is Claude 4.7 or later and that also has preserved thinking.

**First failure.** Every request with thinking enabled returned a 400 error. A search of the code for `budget_tokens` found nothing, because the PHP SDK spells the parameter `budgetTokens`, as the Java SDK does. The C# and Go SDKs use `BudgetTokens`. The spelling makes no difference to the outcome: Claude 4.7 and later models return a 400 error for the parameter under any of these names. The team removed it and adopted adaptive thinking.

**Second failure.** Short sessions now worked, but some long ones still got a 400 error. The app altered its history in three ways:

1. It edited earlier messages when a student corrected a typo.
2. It rebuilt the system prompt and tool list when the subject changed.
3. It replaced old turns with a summary in place.

On models with preserved thinking, each of these invalidates every later thinking block, and the request that follows can get a 400 error.

**Fixes.** The app now stores each assistant turn exactly as the API returned it, thinking blocks included, and only adds to the end of the history. Mid-conversation system messages and server-side context management replaced the code that rewrote the past.

**Finding.** Two separate thinking-related mistakes produced the same status code. Sending `budgetTokens` to Claude 4.7 or later returns a 400 error, while altering history on a preserved-thinking model can lead to one.